Yuki built an internal form for editing bot identities, and it serializes every blank field as `null`. A colleague used it to change only a role and then found the bot's explanatory note gone. Leaving the role blank, oddly, never did any damage.

The form calls the Claude API's Update Service Account endpoint, `POST /v1/organizations/service_accounts/{service_account_id}`, where `null` means something different for each of the two body fields. With `description`, `null` clears the text and stores an empty string. With `organization_role`, `null` leaves the role unchanged. This body therefore erases the description and keeps the role:

```json
{"description": null, "organization_role": null}
```

Yuki changes the form to omit `description` unless someone means to replace or clear it. Omitting either field leaves the service account's current value in place.